**Q: What does `session.thread_idled` mean in multiagent Managed Agents, and how does it interact with a budget cap?**

`session.thread_idled` is a Claude Managed Agents webhook for child threads only. It fires when a subagent thread is waiting for input, or when the thread paused because the session reached its budget cap.

When the whole session pauses at the cap, two more signals appear: a `session.status_idled` webhook fires too, and the stream's `session.status_idle` event carries `stop_reason: budget_reached`.

The exception is a pending tool ask. If another thread is waiting on one, that ask outranks the cap at the session level, so don't count on seeing `budget_reached` as the session's `stop_reason` in that situation, even though a child thread has paused for budget.